**Q: Only getting 20 dreams back from the Claude API. Can I ask for 500 at once?**

No, 100 is the ceiling. On the beta List Dreams endpoint (`GET /v1/dreams`), the optional `limit` query parameter sets the maximum number of dreams in one response. It accepts values from 1 to 100, and you see 20 because that is the default when `limit` is absent. Request the largest page with `limit=100`, and for anything beyond that, pass the response's `next_page` cursor as the `page` parameter.

```bash
curl "https://api.anthropic.com/v1/dreams?limit=100" \
    -H 'anthropic-version: 2026-10-21' \
    -H 'anthropic-beta: dreaming-2026-04-21' \
    -H "Authorization: Bearer $ANTHROPIC_API_KEY"
```